**A conversation about a nightly HR sync on the Claude Admin API**

*Dana:* I'm writing a job that copies people and roles from our HR system into our Claude Console organization. It adds workspace members with `POST /v1/organizations/workspaces/{workspace_id}/members`, and it changes roles or removes people with `POST` or `DELETE` on `/v1/organizations/workspaces/{workspace_id}/members/{user_id}`.

*Ilya:* All three are sensitive actions, the requests that need an access token with the `org:admin` scope by default. What will the job sign in with?

*Dana:* A token from a federation rule with that scope. Can it also promote our new team lead to admin?

*Ilya:* No. A federation rule token can't invite an admin, give a member the admin role, or change or remove an admin, even with `org:admin`.

*Dana:* An API key, then?

*Ilya:* Only if an admin turns on the exception, the setting **Allow API keys to perform sensitive actions** on the Security page in the Claude Console. If you use a personal key or a service account key, the linked account has to be an admin as well. The cost is that whoever finds a leaked key can perform sensitive actions too. With a Console Admin API key they could invite themselves as an admin, and deleting the key wouldn't remove them.

*Dana:* Suppose we accept that.

*Ilya:* Then look closely at how your job treats admins. Once its credential can manage them, a sync from an HR system or an identity provider can remove our admins or strip their admin role.

*Dana:* I'll keep the federation token and leave promotions out of the job.